# Troubleshooting the `wait_20261101` entry in Messages API requests

This entry covers problems with the wait tool, which belongs to async tools on the Claude Messages API. With async tools, an application answers a custom tool call with a running result (`status: "running"`) and sends late results for that call afterward. A valid declaration in `tools` looks like this:

```json
{ "type": "wait_20261101", "name": "wait", "max_wait_seconds": 600 }
```

**A 400 error appears after shared code decorates every tool.** Check what the helper adds. Among the optional tool properties, the wait tool takes `cache_control` and no others. `strict`, `defer_loading`, `allowed_callers` and `eager_input_streaming` each cause a 400 on this entry. Exclude the wait tool from the helper.

**The entry was removed once all jobs finished.** Restore it. The requirement depends on what the conversation history contains. As long as a running result or a late result sits anywhere in `messages`, the request needs the wait tool in `tools`, even if every call ended long ago.

**The application already defines its own tool called `wait`.** A custom tool with that name does not satisfy the requirement, and one `tools` array can't hold both it and the real wait tool. The real tool's `name` must be `wait` and its `type` must be `wait_20261101`, so the custom tool is the one to rename, for example to `pause_queue`.

**The entry is correct and the 400 persists.** Confirm the model. Claude Opus 4.8 and newer models, such as `claude-opus-4-8` and `claude-haiku-5-5`, support async tools. An older model returns a 400 for a request with the wait tool, a running result or a late result. On the Claude API, the Models API reports support in `capabilities.async_tools.supported`.